# Questions and Answers: What the ip-legal Interview Skips

The ip-legal plugin in Anthropic's claude-for-legal repository is set up by its cold-start-interview skill, which prunes later questions according to the practice mix, the set of IP areas a user says they work in.

**When is Part 4, enforcement posture, dropped?**
Claude is told to skip it entirely when the mix contains no enforcement work. The skill's example is OSS (open source software) compliance plus patent prosecution, with no trademark and no assertion work.

**What if only one area involves enforcement?**
The enforcement questions are asked for that area only. A practice with trademark enforcement alongside patent prosecution and OSS answers them for trademark.

**Which finding types does Part 5, escalation, cover?**
Only those the user's areas produce. Clearance is covered only if trademark is in the mix, FTO (freedom to operate) only if patents are, and OSS only if open source is.

**Does everyone answer Part 6, brand protection?**
No. It is skipped when trademark is absent from the mix.

**Is the "patent filing strategy" field always filled?**
No. Under invention intake, if that is added, the field is skipped in the practice profile when patents are not in the mix.

**Why skip so much?**
The skill's instruction is "Branch hard." It holds that a well-scoped interview of 3 minutes, with the right fields filled in, is worth more than one of 15 minutes that leaves seven placeholders the user skipped because they don't apply.